**`The current directory no longer exists` in Claude Code**

Claude Code prints this error when you start `claude` from a directory that was deleted or moved after your shell entered it. It appears in either of two forms, which share one cause and one fix:

```text
The current directory no longer exists (it was deleted or moved). Start Claude Code from an existing directory.
error: The current working directory was deleted, so that command didn't work
```

Because Claude Code can't read its working directory, it exits with code 1 before the session starts. Interactive and non-interactive runs behave the same way.